`maxTurns` is an optional frontmatter field that sets the maximum number of agentic turns a Claude Code subagent takes before it stops. Once the subagent hits that number, Claude Code returns its output marked as partial, and Claude can resume the subagent to carry on. The partial marking needs Claude Code v2.1.246 or later.

```yaml
---
name: repo-auditor
description: Audits a large repository and reports what it finds
maxTurns: 20
---
```